**`ANTHROPIC_DEFAULT_OPUS_MODEL` and `ANTHROPIC_DEFAULT_SONNET_MODEL`**

In Claude Code, `ANTHROPIC_DEFAULT_OPUS_MODEL` determines the model behind the `opus` alias, and `ANTHROPIC_DEFAULT_SONNET_MODEL` determines the model behind the `sonnet` alias. Both variables also feed `opusplan`, a special mode that uses `opus` while planning and then switches to `sonnet` for execution. Under `opusplan`, the Opus variable applies when Plan Mode is active and the Sonnet variable applies when Plan Mode is not active.